A social media manager has two finished videos with two complaints. The first needs new on-screen captions, and the second looks too soft because its resolution is low. He would like to fix both without generating them again.

The QuickDesign skill's UGC video pipeline lists a separate model for each problem. When an already-rendered video needs a new caption, it uses `fal-auto-subtitle`, which is post-processing only and is documented in `../references/auto-subtitle.md`.

When a generated video is too low-resolution, the pipeline uses `topaz-video-upscale` or `bytedance-video-upscale`. Order matters here: the pipeline builds videos from several segments, and the upscaler is run after the final concat, the step that joins those segments into one file. The card `../models/topaz-video-upscale.md` has the details.